**Letting a Claude apps gateway stay ready while Postgres is unreachable**

If the PostgreSQL database behind a Claude apps gateway goes silent, an operator can have `/readyz` continue to report ready for a limited time. The grace period is measured in whole seconds, can run as long as `3600`, and is `0` unless you change it. Configure it in `gateway.yaml` with `store.readiness_grace_seconds`. Only a gateway server on Claude Code v2.1.282 or later supports the option.